To look through the courses, lessons, tutorials, and use cases on Claude Academy, Anthropic's free learning site, Claude has a search tool that can filter by kind and by product. Those two filters cover what type of item is wanted and which product it concerns. In the Claude Academy connector, this read-only tool is named `search_academy`.